A developer at a board-game marketplace has a script that lists the networks allowed to reach Claude using a Console Admin API key. Now the script also needs to change the list, and he wonders whether the key is enough.

In a Claude Console organization, the beta IP allowlist endpoint of the Admin API can be read with an access token that has the `org:admin` scope, a Console Admin API key, or a personal or service account key. A personal or service account key must not be scoped to a workspace, and its linked account must have the admin role. To replace the list, use an access token.

The SDK and the `ant` CLI read a token from `ANTHROPIC_AUTH_TOKEN` or a key from `ANTHROPIC_API_KEY`, and send the key when both are set. His shell needs this first:

```bash
unset ANTHROPIC_API_KEY
```